Browsing the user's actual disk from a file picker, or controlling a desktop app from a dialog, calls for a server that runs locally. Widgets work just as they do on a remote server, and what changes is that the server lives inside an MCPB bundle. The `build-mcp-app` skill in Anthropic's `mcp-server-dev` plugin calls this shape an MCPB-packaged MCP app, and it leaves the details of packaging to a sibling skill, `build-mcpb`.